A security analyst at a publishing house wanted Claude Code to stay off the open web, so she denied the WebFetch tool. Reading a session log later, she found a page downloaded anyway, through a shell command.

The cause is that permission rules and sandboxing work at different layers. A permission rule allows, asks about, or denies a tool or command. Denying WebFetch shuts off Claude's fetch tool and nothing more. As long as Bash is allowed, `curl` and `wget` can reach any URL.

To narrow where those commands can connect, she needs Bash sandboxing, which can limit the hosts they reach. In managed settings the relevant keys are `sandbox.enabled` and `sandbox.network.allowedDomains`, the domain allowlist. She should not treat the result as airtight, because Bash sandboxing isn't a security boundary.